Kostiantyn Vlasenko carried the skills he developed building Respiro into his day job at Mythical Games, where he began committing code releases and shipping features directly. He also shared his Claude folder and workflows with the engineering team. As a result, Mythical had a small internal team delivering work entirely through Claude as of Anthropic's May 1, 2026 profile. The transition was not frictionless: "It's hard for some engineers to switch the mindset of not completely controlling every line of code," he said.